**Q: New to Claude tool use here. My tool returns instantly, nothing runs in the background. What do I look for in the response, and what do I send back?**

Look for the `tool_use` blocks in Claude's Messages API response. Each one is a request to run a tool. Run it, then reply in a `user` message with a `tool_result` block that names the call it answers through `tool_use_id` and carries the output in `content`. In Python:

```python
def make_result(tool_use_id: str, output: str) -> dict:
    return {
        "type": "tool_result",
        "tool_use_id": tool_use_id,
        "content": output,
    }
```

This read-then-reply pattern covers calls that finish right away. It also applies to quick tools inside an async tool loop, where slow tools run in the background: a fast tool such as `list_packages` gets its answer immediately.